**Does the Agentforce ADLC test skill cover security testing as well, or do I need something else for that?**

Security is included. The `agentforce-test` skill in the Agentforce ADLC plugin on the Claude marketplace writes, runs and analyzes structured test suites for Agentforce agents, and those suites are both functional and security tests. Its listed triggers include a user writing or modifying test spec YAML, the `AiEvaluationDefinition`, or running this command:

```
sf agent test create
```

Because the skill handles analysis as well as writing and running, it covers interpreting a suite's results too.